Checking only for `pause_turn` misses some unfinished advisor work in a Messages API agent loop. With the beta advisor tool, an executor model that asks the advisor model for guidance and calls one of your client tools in a single turn produces `stop_reason: "tool_use"` instead. Under both stop reasons the sign in the content is the same: an advisor `server_tool_use` block lacking its `advisor_tool_result`. That combination is a pending advisor call.